# How to sequence a Claude Code rollout as a platform team

The Claude Academy AI-native SDLC playbook (SDLC stands for software development lifecycle) gives platform teams a rough order for setting up Claude Code controls. The steps below group that order into stages.

**Step 1: Start with organization setup.** Setting up Claude Code for the organization is the admin decision map, and it is the recommended place to begin.

**Step 2: Learn the settings model.** Claude Code settings follow an order of precedence, and some keys are managed-only. Review both the precedence and the complete set of managed-only keys at this stage.

**Step 3: Configure server-managed settings.** These come from the Claude admin console.

**Step 4: Set permissions, then sandboxing.** Sandboxing isolates Claude Code's filesystem access and network access at the operating system level.

**Step 5: Add hooks and skills, then distribution.** Hooks come first in the order, skills follow, and plugins and private marketplaces come after both.

**Step 6: Set up managed MCP.** It follows plugins and private marketplaces in the sequence.

**Step 7: Address deployment and networking.** Enterprise deployment precedes enterprise network configuration.

**Step 8: Finish with oversight.** Monitoring and the analytics dashboard come next, then the Compliance API, and the security model is the final item.

Treat the ordering as a rough guide, because the playbook presents it as approximately how a team would roll the controls out.